**I thought Inference hooks only fired on the user's prompt. Can my server also see tool calls or files?**

Yes, when the matching settings are on. Inference hooks, a Claude Enterprise feature, have three events. Each arrives as a frame, a JSON request whose top-level `type` field tells you which kind it is:

- `"prompt"` is sent once for each governed inference request, before inference starts.
- `"tool_call"` is sent when a model response contains tool calls, before any of them runs, in organizations with **Validate tool calls** on.
- `"file"` is sent for a file that a file check covers, before the file is stored, in organizations with **Check files** on.

Branch on `type` to apply the right policy to each event.